**Setting up a Slack channel through the Claude Tag API gave me a 404 that mentions an environment. A 404 means the channel wasn't created, right?**

Not in this case. Check `error.details.error_code`. If it reads `slack_channel_set_up_environment_not_found`, the thing that's missing is the environment, and the message says so:

```text
settings.environment_id: names no environment the organization can use
```

The Claude Tag API (beta, Claude Enterprise organizations only) sets a channel up first and applies settings second. Here the first step worked, so the channel remains set up with nothing stored. The `404` status came from the failed environment lookup.

Fix the environment setting so that it names one your organization can use. After that, you have two options: change the channel's settings, or send the setup request again.